**Onboarding memo: people, non-human accounts, and tokens in customer billing**

To a new engineer on the billing integration:

Our product uses Claude Platform OAuth, which Anthropic offers as a Beta Service that might not be suitable for production use. Three things get loosely called "the credential" or "the account" in our discussions, and they need separate names.

**People belong to Claude organizations.** A Claude organization is an organization account with Anthropic. We have ours, and every customer that links its organization for billing has its own. The word *administrator* covers two roles: a member counts as one with either the Admin role or the Billing role. Someone who holds the Billing role in a customer's organization is an administrator even without the Admin role.

**Our back end is not a person.** Our Claude organization can also contain service accounts, which are non-human. When the back end bills a customer, the account it authenticates as is our app's operator service account. That account is in our organization, not the customer's.

**Tokens belong to connections.** A connection is the record of a link to our app. For each one, `auth.claude.com` returns an access token, and with `offline_access` it returns a refresh token. Together they are the connection's OAuth tokens.

What an access token can bill depends on where it came from:

| Access token | Can bill |
| --- | --- |
| Customer A's | Customer A only |
| Customer B's | Customer B only |
| A sign-in connection's (a person's Claude account linked to our app) | No one |

Customer A's token can't cover customer B's requests, and an employee of customer A who only signs in to our app gives us a token with no ability to bill.